# The smaller tags of the Zoom Accounts API

The Zoom plugin in Anthropic's knowledge-work-plugins repository (directory `partner-built/zoom-plugin`) includes a rest-api skill. That skill's Accounts reference file, `accounts.md`, is an inventory of Zoom Accounts API endpoints. It sorts operations into tags, which are named groups of related endpoints, and gives each operation an HTTP method, a path and an operation ID that names it.

Accounts and Dashboards are the two largest tags. Four smaller ones follow: Data Requests with 5 operations, Information Barriers with 5, Roles with 8 and Survey Management with 4. All of their paths are relative to the base URL `https://api.zoom.us/v2`.

Two of these tags start from a collection path that accepts both `GET` and `POST`. For Information Barriers the path is `/information_barriers/policies`. A `GET` there lists the policies under the operation ID `InformationBarriersList`, and a `POST` creates a policy under `InformationBarriersCreate`. Roles follows the same pattern at `/roles`: `GET` lists roles and `POST` creates a role. The listing operation's ID is simply `roles`, and the creating operation's ID is `createRole`.

Survey Management differs because all four of its operations use `GET`. The call to `/surveys` gets surveys (`getAccountSurveys`). Adding an ID, as in `/surveys/{surveyId}`, gets survey info (`getSurveyInfo`). Two longer paths extend that one: `/surveys/{surveyId}/answers` gets survey answers (`getSurveyAnswers`), and `/surveys/{surveyId}/instances` gets survey instances (`getSurveyInstancesInfo`).

According to the reference file, scope names are defined per operation and are frequently granular, so a developer should check the Zoom API Hub operation page for the exact scopes before implementing any of these calls.